Groups, macros, organizations, queues, requests, satisfaction ratings, search results and SLA policies each have a matching listing tool for Zendesk work in Claude. After the shared prefix `C_zendesk-public-api_`, the names are `list_groups`, `list_macros`, `list_organizations`, `list_queues`, `list_requests`, `list_satisfaction_ratings`, `list_search_results` and `list_slapolicies`, so one full name reads `C_zendesk-public-api_list_macros`. These eight tools are part of the Claude marketplace plugin Zendesk MCP Bridge.